**Testing whether an agent's effort is high in Terraform**

Checking for high effort used to mean writing `model.effort == "high"`. Now that the setting is an object, the test is `model.effort.high != null`. Every expression reading a setting that changed from string to object has to be edited. Outputs are affected too: one that forwards such a value has a new type, visible to any configuration consuming it via `terraform_remote_state`. These edits belong to the upgrade from 0.1.0 to 0.2.0 of the Anthropic Terraform provider.